**Support staff need Claude tools but shouldn't have engineering's access**

*One organization, three groups with very different needs. How do people handle that on Claude Platform?*

Assign each team or department a workspace, which helps with both cost allocation and access control. A typical split gives the engineering team developer access, gives data science its own API keys, and gives support limited access for customer tools. One caution before you commit: this pattern is built on workspace roles and API keys, and those work differently on Claude Platform on AWS and on Claude Models on Google Cloud (Anthropic managed). If you're on either one, learn how access works there before planning your workspaces.